**What to learn first with the Zoom Video SDK for Windows**

Newcomers are advised to read before they build: an overview comes first, followed by the architecture pattern. Build errors get fixed next, which means sorting out SDK header dependencies and the required include order. After that come JWT authentication with session join, then the Windows message loop that resolves callback problems, then video through either the Canvas API (rendered by the SDK) or the Raw Data Pipe. Troubleshooting with error code tables and a diagnostic checklist closes the sequence. The partner-built Zoom plugin's `video-sdk/windows` skill, in anthropics/knowledge-work-plugins, calls this order its Quick Start Path.